More time on negotiation for counsel, a record of AI use for the firm, and compliance officers who can concentrate on deciding cases rather than putting them together: these are the results that Anthropic claims for bringing Claude into middle-office compliance and legal work. The claim appears in its guide "The AI investment firm".